Ten thousand characters could be the most file text that an application wants to return to Claude from a single read. With the Claude API text editor tool, that limit is declared in the tool's definition, and the developer's own code enforces it by truncating the contents whenever it runs a `view` command. Tool versions older than `text_editor_20250728` are not compatible with the setting. The optional parameter that holds the number is `max_characters`, used below in Python:

```python
tools=[
    {
        "type": "text_editor_20250728",
        "name": "str_replace_based_edit_tool",
        "max_characters": 10000,
    }
]
```